The instructions stage is the second of three stages in progressive disclosure, the staged loading that Claude skills use to optimize token usage. It follows the always-visible metadata and loads when the skill is relevant. The Claude Cookbook custom skills notebook published October 15, 2025 described this stage as covering all of the skill's `.md` files and recommended under 5,000 tokens for it.